Adapting content that works to a new product, format, audience or language is done through variants on one of the video platforms listed on the Claude Marketplace. The sequence has two steps: the user begins with a ready-made preset, then makes variants of whatever worked. A marketing team could, for example, turn an ad that works into a variant in another language. The platform that describes this workflow is OpenArt, an AI video agent powered by Claude.